A user reading the results of a measured latency search on a Claude API workload should be able to see what a skipped paid lever would have cost, and whether the limit that excluded it was their own. The row therefore gives the price, and where the default limit per task applied because the user named none, it adds that no extra cost was agreed. This is how the options table records a lever whose status is "not tried" for the reason "above your cost limit".